**Why a Claude Code plugin's `.npmrc` has no effect on its dependency install**

Values in a plugin's `.npmrc`, `.env`, or `bunfig.toml` never reach npm or Bun during Claude Code's automatic dependency install. The package manager works away from the plugin's files and sees just a copy of the dependency list that Claude Code checked. It gets 60 seconds, after which Claude Code halts it and counts the install as a failure. Only on success does `node_modules` move into the plugin from that separate install folder.